**The `allow` answer from a console hook**

A hook delivered to Claude Code from the Enterprise Admin Console (version 2.1.336 or later) can answer `allow` to approve a tool call. Claude Code then carries out the call with no prompt to the developer. The exception is a call that matches a deny rule or an ask rule, which the hook's approval doesn't bypass. For Bash there is a further consequence: a command that the hook approves executes outside the sandbox if no setting has turned the sandbox on.